A product manager presses for a simple yes or no on a new scheduling method her team built. She types, "Just tell me whether we can get a patent on it."

Under the `invention-intake` skill in Anthropic's ip-legal plugin (repository anthropics/claude-for-legal), Claude is told never to conclude that an invention is "patentable." The screen can reach only three findings. The invention passes the initial screen and warrants a prior-art search and registered-practitioner review, or it needs more information, or it hits a disqualifier.

The limit exists because the skill performs no prior-art search and no claim construction, both of which it says a patentability opinion requires. Where a point is uncertain, the instruction is to flag it so that a registered patent attorney or agent decides. The product manager therefore gets one of the three findings and the flagged points for a practitioner.